A TypeScript developer making a homework-feedback tool has found where agents live in the Anthropic SDK and now needs the part of the library that deals with sessions. Looking through the agent methods hasn't shown where that is.

In Claude Managed Agents, agents and sessions are separate resources, with the endpoints `/v1/agents` and `/v1/sessions`. The Anthropic TypeScript SDK mirrors that with two namespaces that sit side by side under `beta`:

```
client.beta.agents
client.beta.sessions
```

The first is for agents and the second is for sessions, so the developer should move the search over to `client.beta.sessions`. Both carry the `beta` segment because Managed Agents support in the SDKs is beta.

The same two paths hold in the Anthropic Python SDK and the Anthropic Ruby SDK. If the grading scripts are later rewritten in Python, sessions are still reached through `client.beta.sessions`.